`Successfully deleted /memories/sprint.txt` is what Claude should read after your application removes that stored file. If Claude asks to remove it a second time, nothing is left at the path, and the recommended answer changes to the error result shown below. The same message covers a missing directory. These two replies are the recommended outcomes of the `delete` command in the Claude API memory tool.

```json
{
  "type": "tool_result",
  "tool_use_id": "toolu_01C4D5E6F7G8H9I0J1K2L3M4",
  "content": "Error: The path /memories/sprint.txt does not exist",
  "is_error": true
}
```